A game studio has moved its character-dialogue service from Amazon Bedrock to Claude Platform on AWS, where Anthropic operates Claude and AWS supplies authentication and billing integration. The finance lead asks the developer who will send the invoice now and where the subscription is managed.

AWS Marketplace is the place for both subscription and billing. AWS remains the invoicing party after the move, but the billing channel changes from a native AWS service to AWS Marketplace. AWS commitment retirement stays the same.

To manage the subscription, the studio goes to aws.amazon.com/marketplace. One point needs attention during a migration: negotiated discounts and AWS Marketplace private offers do not transfer automatically between Bedrock and Claude Platform on AWS. If the studio had such terms, it should work with its Anthropic account representative to set up commercial terms for the new platform.